Hand-picking the block to mark for prompt caching is optional on the Claude API. A PHP helper that assembles requests of varying shape may not want logic for finding the right block each time. It can have the marker land automatically on the last cacheable block instead. The Anthropic PHP SDK offers this through a top-level argument that sits beside `model:`, `maxTokens:` and `messages:` in `$client->messages->create(...)`, and its name is `cacheControl:`.